**Trying Claude from existing OpenAI or Apple code**

A team whose code already uses the OpenAI SDK may want to test Claude or compare it with other models. A layer intended for that testing and comparison lets the SDK send calls to the Claude API, and it is called OpenAI SDK compatibility. A team writing Swift against Apple's Foundation Models framework can plug Claude in as a language model there, using the package that Claude Platform lists as Apple Foundation Models.